**Q: I work in sales ops and I'm curious what kinds of alerts or automations Anthropic built internally with Claude Code. What did they make?**

Anthropic's Enterprise AI Transformation Guide describes two from its Revenue Operations (RevOps) team. First, a RevOps engineer used Claude Code to create automated email systems that pull first-party usage data from Databricks and generate personalized account alerts containing charts and insights. Second, Anthropic says Claude Code enabled the rapid development of Slack notification systems that trigger when customers create new Anthropic organizations. Those Slack notifications keep Anthropic's sales teams informed in real time.